**Claude Haiku 5.5: lifecycle and platforms**

Claude Haiku 5.5 is Anthropic's model for high-volume, latency-sensitive work such as classification, routing, extraction, and subagent tasks. It came out on October 7, 2026, and its lifecycle status is Active (latest). The retirement commitment sets a floor: the model will be retired no sooner than October 7, 2027, one year after release. That date marks the earliest point at which retirement could happen, so a team should read it as a minimum period of availability.

Seven platforms offer the model. Five of them use the plain ID `claude-haiku-5-5`, while the two Amazon Bedrock options add a prefix:

| Platform | Model ID |
| :---- | :---- |
| Claude API | `claude-haiku-5-5` |
| Amazon Bedrock | `anthropic.claude-haiku-5-5` |
| Amazon Bedrock (bedrock-runtime) | `global.anthropic.claude-haiku-5-5` |
| Claude Models on Google Cloud (Google managed) | `claude-haiku-5-5` |
| Microsoft Foundry | `claude-haiku-5-5` |
| Claude Platform on AWS | `claude-haiku-5-5` |
| Claude Models on Google Cloud (Anthropic managed) | `claude-haiku-5-5` |

Google Cloud appears twice because there is a Google managed offering and an Anthropic managed offering, and Claude Haiku 5.5 is available in both. AWS users have three routes: the two Bedrock options and Claude Platform on AWS.

An application that needs the model's limits and capabilities can ask for them in code. The Models API answers such queries programmatically, so the values do not have to be copied by hand into configuration.